# Worked example: the life-context check in `study-plan`

The `study-plan` skill in the Law Student plugin (repository anthropics/claude-for-legal) starts from the position that over-ambitious plans fail. This hypothetical session follows its instructions for testing a student's hours.

A student preparing for the bar says she can study 30 hours a week. The skill has Claude take inputs singly and wait for each reply, so the next message is only the life-context question. It asks what else fills her week, such as a job, family, commute, workout, therapy or clinic. She gave a target number during the plugin's first-run interview, called cold-start, but the check is still required. In the skill's words, "The profile captures what the student said; the life-context check captures whether it's sustainable."

**If she answers.** She reports a job and a commute. Claude is to convert her figure to hours per day (30 hours across 6 study days is about 5), rate the load as realistic, tight or unsustainable, and offer to adjust it. Suppose the check brings the number down to 22. The plan uses 22 and records the change in its `confidence_flags` block, where such caveats are kept.

**If she says "just build it".** The skill respects the refusal and adds this entry, with the placeholders filled in:

```
Life-context check declined; plan assumes [N] hours/week is sustainable. Revisit at end of week 2 if adherence is below [X]%.
```

On either path, two inputs remain. She selects from MBE practice, essays, flashcards, outlining, drilling and re-reading, and the schedule is weighted toward what she says she will actually do. She also names her days off, since the skill holds that a 7/7 schedule fails in week 3. Claude then summarizes the plan in prose, asks her to confirm it, and adjusts it before writing the file.